**Claude Opus 5.5 thinking blocks travel further**

Claude Opus 5.5's thinking blocks are portable in two ways that Claude Opus 5.6's aren't. They carry over to several other models, and they have no tie to an account (an organization, on the Claude API). Blocks from Claude Opus 5.6 don't carry over to other models and work only in the account that produced them or a linked one; elsewhere the API drops them.